**Diagnosing a `400 Bad Request` with code `-32020` on an MCP events call**

An HTTP `400 Bad Request` carrying error code `-32020` on a Streamable HTTP call such as `events/poll` is `HeaderMismatch`. One cause under the Model Context Protocol Events extension proposal (SEP-3415, created 2026-10-05) is that the header holding the event name was left off or disagrees with `params.name` in the body. That header is `Mcp-Name`. Event names unsafe to write as plain ASCII header values have their own requirement: the client MUST put them in `Mcp-Name` using the Base64 sentinel format that Streamable HTTP defines.